If the environment key is supplied both as a flag and as a variable, the flag wins: `--environment-key` overrides `ANTHROPIC_ENVIRONMENT_KEY`. Leave the flags off, and the key and environment ID are read from `ANTHROPIC_ENVIRONMENT_KEY` and `ANTHROPIC_ENVIRONMENT_ID`. Stopping the process with SIGINT or SIGTERM lets in-flight work drain before a clean exit. These startup and shutdown rules belong to `ant beta:worker poll`, the `ant` CLI command that runs tools for Claude Managed Agents in an environment you host yourself.